`event.type` tells an application what each streamed event from a Claude Managed Agents (beta) session means. An `agent.message` event holds blocks in `event.content`, with text in `block.text`. An `agent.tool_use` event names the tool in `event.name`, such as `write` or `bash`. A `session.status_idle` event means the agent has finished. This Python loop over an open event stream handles all three:

```python
for event in stream:
    match event.type:
        case "agent.message":
            for block in event.content:
                if block.type == "text":
                    print(block.text, end="")
        case "agent.tool_use":
            print(f"\n[Using tool: {event.name}]")
        case "session.status_idle":
            print("\n\nAgent finished.")
            break
```